# Five mistaken assumptions about mixed tool turns in the Claude API

A mixed turn is one in which Claude calls a server tool (run by the API, such as `web_fetch`) and a client tool (run by your code) in the same group of parallel calls.

**"A result always sits right after its call."** In a mixed turn the `server_tool_use` block is in one response and its result block is in the next. The link between them is `tool_use_id`, and position means nothing.

**"The second response restates the call, so the first can be dropped."** The `server_tool_use` block is not repeated. Later requests carry the first response, the `tool_result` user message and the next response in order, with each response as its own `assistant` message.

**"The fetched text is a plain string on the result block."** A `web_fetch_tool_result` block holds the `srvtoolu_` ID and a `content` object of type `web_fetch_result`. That object has the `url` and a nested `document`, whose `source` for a text article looks like this:

```json
{"type": "text", "media_type": "text/plain", "data": "Full text content of the article..."}
```

**"Mixed turns need a separate code path from client-only turns."** One path serves both. It builds a `tool_result` for every `tool_use` block and sends those blocks back with the same `tools`.

**"Server tools need special wiring in the request."** They share the `tools` array of `client.messages.create` with your own tools. An entry such as `{"type": "web_fetch_20250910", "name": "web_fetch", "max_uses": 5}` goes next to a user-defined tool like `run_command`, which has a `name`, a `description` and an `input_schema`.